**Which JSON Schema version an MCP tool schema uses**

JSON Schema 2020-12 is what applies when a Model Context Protocol tool's schema leaves out the `$schema` field. In MCP version 2026-07-28, this default covers both schemas a tool can carry: the one describing its parameters and the optional one describing its output, called `outputSchema`. The parameter schema has one further rule. A server cannot set it to `null`, even for a tool that takes nothing, because it MUST be a valid JSON Schema object. That parameter schema is the field named `inputSchema`.